**I keep seeing IDs that start with `fdis_` in our Claude Platform setup. What are those objects, and what is their `jwks` field for?**

An `fdis_` ID belongs to a federation issuer, one of the resources in Workload Identity Federation (WIF). An issuer registers an OIDC identity provider, such as GitHub Actions, with your organization. Federation rules then refer to the issuer to let its JWTs mint tokens that act as a service account.

The `jwks` field determines how Anthropic gets the provider's signing keys. It is a discriminated union, meaning an object whose `type` value decides which other fields go with it. Three types exist: `discovery`, which needs no other field; `explicit_url`, which comes with a `url`; and `inline`, which comes with a `keys` array. You can create issuers through the Admin API with an `org:admin` OAuth token.